**How to port a self-hosted worker from TypeScript to Python or Go without losing tool results**

Changing the SDK language of a worker can change how its tool calls fail. The worker here is the process that runs Claude Managed Agents sessions in a self-hosted sandbox. Managed Agents is in beta, with the header `managed-agents-2026-04-01`.

1. **List every custom tool that the old worker served.** After the move, each one still needs a worker or a client that serves it, because only then does a call get a result. A tool that the port leaves unserved shows up as a session that is `idle` with the stop reason `requires_action`.

2. **Find the wrapped MCP servers.** These are MCP servers that the worker calls through an MCP client. Note which clients have no timeout.

3. **Record what protected those calls before.** In TypeScript, a hung call on a client with no timeout set ends through the MCP SDK's default request timeout, after about a minute.

4. **Record what protects them after.** In Python, the same hang lasts until the worker's tool call limit fires at 325 seconds. Go behaves alike: its backstop is also the worker's tool call limit, and it also fires after 325 seconds.

5. **Compare the two.** The backstop moves from the MCP SDK to the worker, and the wait for an error tool result grows from roughly a minute to 325 seconds, more than five times as long.

6. **Set a timeout on each MCP client in the new worker.** Revisit any alert threshold that assumed the TypeScript delay.